A wine-pairing app for restaurant staff keeps its API bill down by only adding new turns to the end of each conversation. Its developer is moving it to Claude Fable 5.2 and wonders how much rework the model's reasoning rules will demand.

The rule is preserved thinking: a `thinking` block sent back to the Claude API stays valid only if the `system` prompt, the set of `tools` and the earlier messages match what its `signature` recorded. The discipline that satisfies it is very nearly the one that prompt caching rewards, so a harness that is already append-only for caching pays nothing extra.

The developer should confirm that nothing already sent changes, even indirectly. Rebuilding the system prompt with tonight's wine list between requests would count as a change, although no message was touched.